The `audit.md` file of the eval-audit-and-sweep skill, in Anthropic's cwc-workshops GitHub repository, tells Claude how to word the report it gives a user after auditing an LLM evaluation. Findings are to be framed as observations and suggestions, with phrases such as "you might consider…" preferred over "this is wrong" or "you must change this." For each finding Claude states what it observed, why it might matter and one concrete change that would address it, and then lets the user decide.